**The adapter in the Chat SDK quickstart**

The Chat SDK adapter is the piece to swap when changing where the Chat SDK quickstart for Claude Managed Agents (beta) is used. The quickstart is a research analyst in a browser chat built with Vercel's Chat SDK. Swapping the adapter moves the same handler to Slack, Teams, Discord, or WhatsApp. The application is available in the `anthropics/claude-quickstarts` GitHub repository under `managed-agents/chat-sdk`.